**Our Claude Code plugin is only meant for my team. Doesn't putting it in a marketplace make it visible to everybody?**

Not if the repository is private. A marketplace that you run yourself is a `.claude-plugin/marketplace.json` file in a git repository, and access to the marketplace follows access to that repository. Whoever can clone it can install from it, so a private repository gives you a private marketplace.

For a team plugin, put the marketplace file in a private repository that your teammates can clone. The rule also works in the other direction: in a repository that anyone can clone, anyone can install the plugin. This applies to git-hosted marketplaces.